Two figures describe the reach of a TRES Finance rollup rule: the number of sub-transactions it matches and the number of distinct parent transactions behind them. They arrive as the fields `subTransactionCount` and `transactionCount`:

```graphql
{
  subTransactionCount
  transactionCount
}
```

The caller supplies the rule as a `RollupRuleInputType!`, `startDate` and `endDate` as `Date` values, and `interval` as an `Interval`. The GraphQL query with this signature is `subTransactionRollupRulePreview`, used by the tres-rollup-review skill of the TRES Finance plugin for Claude Code.